A systems integrator, Devon, is helping a client move part of its TDengine IDMP setup. He has to learn what can be taken out, check whether anyone already ran a transfer, and fetch a resulting file. He keeps confusing the step that produces a package with the step that retrieves it.

Devon's skill is `idmp-data`, the data import/export skill in the TDengine IDMP Plugin on the Claude plugin marketplace. It is used to inspect exportable root elements, which tells him what is available for export. It reviews import/export records, where he can look for an earlier transfer. It downloads artifacts, which covers fetching the file.

His confusion is addressed directly, since `idmp-data` is also used to distinguish three flows: package export, artifact download, and import. Exporting a package and downloading an artifact count as separate flows, and importing is a third.